# How to Run the Guided Setup of the Sentry Triage Quickstart

The Sentry triage quickstart in anthropics/claude-quickstarts builds a scheduled Claude Managed Agent that reports on recent Sentry issues. Claude Code can walk you through the setup.

**1. Gather the prerequisites.** You need Claude Code, uv, `jq` and the `ant` CLI at version 2.0 or later (`brew install anthropics/tap/ant`). For Anthropic auth, either run `ant auth login` once or put `ANTHROPIC_API_KEY` in `.env`. You also need a Sentry account with access to the organization and project you want triaged.

**2. Launch the script.**

```bash
cd managed-agents/sentry
./start.sh
```

It installs or updates Sentry's Agent Plugin for Claude Code at project scope, which `.claude/settings.json` records, and then starts Claude with the repository's walkthrough.

**3. Sign in to the plugin if asked.** The plugin gives the conversation an authenticated Sentry MCP connection, which lets Claude list your organizations and projects and confirm the target with you rather than guess. Should Claude report the plugin's `sentry` server as unauthenticated, run `/mcp` inside Claude Code and sign in.

**4. Narrow the grant.** A further browser authorization opens during `./agents/setup.sh`. On Sentry's approval screen, keep only **Inspect Issues & Events** and **Seer** checked, and untick **Triage Issues** and **Manage Projects & Teams**. Separately, the agent allowlists just four MCP tools (`search_issues`, `search_events`, `get_sentry_resource`, `analyze_issue_with_seer`), so both the grant and the tool list are read-only.

**5. Decide about the schedule.** The guide provisions the resources, creates the schedule, runs it once and downloads the report. It finishes by asking whether to leave the schedule active.